**Converting Java code from the synchronous Claude client: what to import**

When code moves from blocking Claude API calls to futures, the configuration carries over, because the asynchronous client of the Anthropic Java SDK supports every option that the synchronous one does. Call sites need attention instead, since most methods now return `CompletableFuture`s. Two SDK class names gain an `Async` suffix: `AnthropicClientAsync` lives in the `com.anthropic.client` package, and `AnthropicOkHttpClientAsync` lives in `com.anthropic.client.okhttp`.

```java
import com.anthropic.client.AnthropicClientAsync;
import com.anthropic.client.okhttp.AnthropicOkHttpClientAsync;
import java.util.concurrent.CompletableFuture;
```